To get a month's roster, plan, and general ledger (GL) payroll compared, with every mismatch listed and a by-cost-center result saved to the close folder, one instruction in Claude Cowork covers the whole job:

```
Reconcile March headcount across the Workday roster, the FY26 plan, and payroll in the GL. Match by cost center and employee ID, list every difference (unplanned hires, budgeted heads still open, roster entries with no payroll, contractors miscoded as FTE), and write the reconciliation by cost center to the close folder.
```

March and FY26 are the example period, and FTE means full-time equivalent. Claude Academy offers this text as the sample headcount reconciliation prompt.